Not every organization or Bundle accepts credential changes from code. Where data is stored outside the US, the organization is among those with restricted changes, so adding and updating credentials is unavailable to it. Separately, the Bundle attached by an on-call setup is one of the Claude Tag Bundles that can be altered only in claude.ai. Check both conditions when planning to manage the service secrets that Claude uses from Slack with the Claude Tag API (beta, Claude Enterprise organizations only).